**Stop matching on apology phrases to catch refusals**

*For ages I've detected Claude's safety refusals by scanning the reply text for wording like "I can't help". It's brittle. Does the Claude API give TypeScript code anything structured?*

Yes. A safety refusal is signalled by `stop_reason: "refusal"` on the Messages response, and the response then includes a `stop_details` object with structured information about that refusal. Check the stop reason and the presence of the object together, then read its `category` and `explanation` fields:

```typescript
if (response.stop_reason === "refusal" && response.stop_details) {
  console.log(`Category: ${response.stop_details.category}`);
  console.log(`Explanation: ${response.stop_details.explanation}`);
}
```

Be ready for `category` to be null when you store or display it.